`external_user_details.name_hash` takes the place of `name` on a Claude Platform user profile when you can't share the end customer's name. In that case, omit `name` and send the hash. If you do send `name`, it should be the end customer's real-world name, which for a company means the legal name if you know it. Email works only through a hash: a user profile has no field for the address itself, so you send `external_user_details.email_hash`.